`configs` outranks `default_config` in `agent_toolset_20260401`, the built-in toolset of Claude Managed Agents (beta). The `default_config` object is the baseline applied to every tool in the set, and a per-tool entry in the `configs` array overrides that baseline for the tool it names. In this example `edit` ends up enabled even though the baseline says otherwise:

```json
{
  "type": "agent_toolset_20260401",
  "default_config": { "enabled": false },
  "configs": [{ "name": "edit", "enabled": true }]
}
```